"Remote Control is disabled by your organization's policy" covered an extra case before Claude Code v2.1.281. It also appeared when Claude Code hadn't loaded the organization's policy on the machine, for example after starting offline. Remote Control is the feature that links claude.ai/code or the Claude mobile app to a local session. Later versions give that state its own message, "Couldn't verify your organization's policy for remote control".